**Q: Seeing a `ccpool_` value in `environment_id` for a Claude Tag Slack channel. What is that?**

It is the identifier of a self-hosted runner pool. The `environment_id` setting (String), returned under `items.settings` by the `anthropic_beta_claude_tag_slack_channels` data source in the Anthropic Terraform provider, can hold either of two kinds of value, and the prefix tells them apart. A value starting with `env_` is the environment that Claude's sessions run in. A value starting with `ccpool_` identifies a self-hosted runner pool.

The nearest settings level that sets `environment_id` decides which value applies. If you read the channel with `include_inherited = true`, the `environment_id` member of `sources` names the level it came from.